**Q: My understanding is that only actions can return UI components in the email agent demo's design, and listeners can only report that they ran. Correct?**

Listeners can return components too. The undated UI state proposal for the Claude Agent SDK email agent demo adds an optional `components` array to `ListenerResult`, the same field it adds to `ActionResult`. A listener's result must include `executed`, a boolean, and `reason`, a string. It may also include `actions`, an array of strings.

```typescript
interface ListenerResult {
  executed: boolean;
  reason: string;
  actions?: string[];
  components?: ComponentInstance[]; // NEW
}
```

A `ComponentInstance` identifies a component through three strings: `instanceId`, `componentId` and `stateId`. This TypeScript shape is proposed, with `components` the one field marked as new.